# Design note: what a resolved promise means on TypeScript Agent SDK control calls

Several `Query` methods in the TypeScript Agent SDK return promises whose outcome needs interpretation, so a wrapper around them shouldn't equate "resolved" with "took effect".

**`seedReadState(path, mtime)`** marks a file as read. Its `mtime` is the modification time when the earlier read happened, in whole epoch milliseconds such as `Math.floor(stat.mtimeMs)`. A file modified on disk after that time is left unmarked, yet the promise resolves either way. The wrapper should report "requested", because it can't know whether the mark was made.

**`setMcpPermissionModeOverride(serverName, mode)`** sets a stricter permission mode for one MCP server. A result of `{ warning }` means that no server with that name is known yet. Claude Code keeps the override and applies it when a server with the exact name connects, so the wrapper should log a possible typo and carry on. Of the three modes, `'default'` evaluates calls as Manual mode does, `null` clears the override, and `'auto'` uses the auto mode classifier. Claude Code rejects `'auto'` when the session has no classifier available.

**`backgroundTasks(toolUseId?)`** moves foreground work to the background and has three outcomes. `true` means that a task was backgrounded or that no ID was given, so it doesn't prove that anything moved when the argument was omitted. `false` means that the ID matched no foreground task. A rejection occurs when background tasks are disabled for the session, for example with `CLAUDE_CODE_DISABLE_BACKGROUND_TASKS`, and nothing is backgrounded.

**`applyFlagSettings(settings)`** changes settings mid-session. It succeeds when given system prompt options, but those are resolved once at startup and the running session keeps the original value. The wrapper should start a new session for such a change.